More than roughly 10 renewals in the reporting window is the threshold at which a dashboard gets offered, and a user's request triggers the offer at any count. What goes on it is a tally of contracts per urgency tier, a cancel-by timeline, and a register that can be sorted, showing each counterparty with its renewal date, annual dollar value and owner. Claude receives this instruction from the renewal-tracker skill in Anthropic's claude-for-legal commercial-legal plugin.